**Q: I'm joining an Agent Battle session on my own laptop. Am I right that I won't need to set up a tunnel for the cloud agent to reach my Minecraft bot?**

That's right. Participants in Agent Battle, the Claude Managed Agents workshop in anthropics/cwc-workshops, never create tunnels. Your bot dials out, making an outbound WebSocket connection to the event server's `/relay/ws` endpoint. The agent running in Anthropic's cloud then reaches your bot at `/p/<key>/mcp` on the event server, and the calls are relayed over the connection your bot opened.

Because every bot connects outward, the event server is the only component that needs a public URL, and nothing on your machine is exposed to the internet.